"No pending proposals. Playbook is up to date." is the reply Claude is told to give, before stopping, when the proposals file is missing or empty in Anthropic's Commercial Counsel plugin. The check comes right after the first instruction, which is to load the playbook-monitor agent and run its review and approval flow, Step 5. Both instructions come from the `review-proposals` skill in the `commercial-legal` plugin of the anthropics/claude-for-legal repository.